The same 1,370 tokens were written to the prompt cache twice in a three-request Claude Sonnet 4.6 conversation whose breakpoint was in the first message. The first write came from the opening request, and the second request then got a full 1,370-token read with 0 written. The third request got 0 read and repeated the write. What differed was the thinking budget: 4,000 on the first two requests and 8,000 on the third. That budget is `budget_tokens`, the setting of extended thinking (type `"enabled"`), which is deprecated on Claude Platform.